# How to Import an Unfamiliar Server into the MCP Inspector

The MCP Inspector (v2) can import a server from a Server Card or from a pasted `server.json`. Both are descriptions that somebody else wrote, so check them as you go.

**1. Treat the card as a claim.** A Server Card is advisory. Where it disagrees with the live connection, the Inspector uses the live value and shows the difference. A card reached through a redirect lists every origin it passed through.

**2. Check whether `extensionsInfo` counts.** Cards may come over plain HTTP or from private hosts, but the Inspector uses a card's `extensionsInfo` only if the card arrived over HTTPS from the remote URL's own origin with no cross-origin redirect. Inline catalog entries never qualify. Anything else appears as untrusted and is never acted on.

**3. Fill in the requested secrets.** A header or URL variable that the remote declares secret is a masked field, and the URL and header preview masks its value too. In the CLI, card-declared secrets are masked in `--server-card` input errors and in the error envelope of later failures, but not in a successful method's output.

**4. Review the launch.** For an imported `server.json` launch, the web client shows the exact command and every environment-variable value before saving, and it requires confirmation. Look closely at flagged runtime-control variables such as `NODE_OPTIONS` and `npm_config_registry`. Packages with an invalid environment-variable name or unsafe tokens are rejected.

**5. Isolate what you don't trust.** A stdio server is a local process running as you, so connect one directly only if you would trust it with your stored secrets. Otherwise use a container as the stdio command:

```
docker run -i --rm --network none <image>
```

HTTP and SSE servers run no local code and need no process isolation.